**Just installed Claude Security. How do I kick off a scan, and do I have to click through a menu each time?**

Type `/claude-security` at the Claude Code prompt. The Claude Security plugin opens a menu of jobs, such as **Scan codebase**, scanning a set of changes, and **Suggest patches**.

The menu is optional. You can request a job directly by passing it as arguments to the command:

```text
/claude-security scan my branch
```

Plain language works as well. For example, you can tell Claude Code "scan the whole repo with the Claude Security plugin".